**Q: Someone mentioned a "batch tool" for Claude. What is it, and is it a setting I switch on?**

It is something you build, not a setting. A batch tool is a developer-defined tool whose job is to invoke multiple other tools simultaneously. Claude calls it once and passes a list of invocations, each naming another tool and giving that tool's arguments. Your code then runs those tools and returns the collected results.

The Claude Academy course "Claude with Amazon Bedrock" teaches the pattern because some versions of Claude often issue independent tool calls sequentially, even though Claude can natively request several at once. Implementing a batch tool greatly increases the chances of Claude making multiple tool calls in a single message. It improves the odds rather than guaranteeing the behavior.